**Listener IDs, names and file names in the email-agent demo**

Naming conventions for listeners, the event-driven TypeScript scripts of the Claude Agent SDK email-agent demo, cover three things. The `id` in `config` should be descriptive and unique. The `name` should be human-readable, because it is meant for UI display. The file name should be kebab-case and match the listener's purpose, as in `boss-urgent.ts`:

```typescript
export const config: ListenerConfig = {
  id: "boss_urgent",
  name: "Boss Urgent Watcher",
  enabled: true,
  event: "email_received"
};
```